# How to rewind Agent SDK file changes from the Claude Code CLI

File checkpointing in the Claude Agent SDK backs up files before the Write, Edit or NotebookEdit tools modify them. Each prompt that starts a turn is a checkpoint, identified by the UUID of its user message. The SDK's `rewindFiles()` (TypeScript) and `rewind_files()` (Python) methods restore files to a checkpoint, and the command line can do the same job.

**Before you start**

- Keep two values from the agent run: the session ID and the checkpoint UUID.
- Install Claude Code, which is where the required `claude` executable comes from.

**Steps**

1. Put your saved values in place of the two placeholders and run:

```bash
CLAUDE_CODE_ENABLE_SDK_FILE_CHECKPOINTING=true claude -p --resume <session-id> --rewind-files <checkpoint-uuid>
```

2. Leave the environment variable at the front of the line. The SDK enables checkpointing for you, but a direct `claude -p` call needs `CLAUDE_CODE_ENABLE_SDK_FILE_CHECKPOINTING` set by you.

3. Read the output. A successful rewind prints this line, and the command then exits with no prompt sent:

```
Files rewound to state at message <checkpoint-uuid>
```

**What the rewind covers**

Claude Code deletes the files it created and returns the files it modified to their content at the checkpoint. The conversation history stays as it was. Changes made by `sed -i` or another Bash command are not undone, unless a tool such as Write or Edit had modified that file in the main conversation. Subagent edits aren't tracked, but edits from a skill with `context: fork` running in the foreground are.